**Q: I'd really like Claude Code to never run a shell command containing "drop table". What would a script for that look like?**

Use a `PreToolUse` hook, which runs before a tool call and can block it:

```bash
#!/bin/bash
INPUT=$(cat)

COMMAND=$(echo "$INPUT" | jq -er '.tool_input.command // ""') || { echo "Blocked: can't read hook input" >&2; exit 2; }

if echo "$COMMAND" | grep -qi "drop table"; then
  echo "Blocked: dropping tables is not allowed" >&2
  exit 2
fi

exit 0
```

The script reads the event JSON from stdin and extracts the command with `jq`. On a match, exit 2 blocks the call, and the stderr line becomes Claude's feedback. If `jq` can't read the input, the script also blocks. A missing command turns into an empty string, so the script makes no decision. The final `exit 0` leaves the call to the normal permission flow.